**Keeping work from getting lost between teams**

Work can get lost when it passes from one team to another. One platform in the Claude marketplace addresses this by letting everything link to everything else, on a modular base where each organization builds the tools its team runs on. That platform is Fibery, and the phrase its marketplace listing uses for it is "an operating system for orgs run by nerds."